Samir writes a script that changes a bot's role and then posts a confirmation to his team's chat. He would like to print the resulting values and who made the edit without keeping his own log.

The Claude API's Update Service Account endpoint (`POST /v1/organizations/service_accounts/{service_account_id}`) returns a `ServiceAccount` object. The example 200 response looks like this:

```json
{
  "id": "svac_01SDCCSbTxrXDpWc1phhtcfK",
  "archived_at": "2019-12-27T18:11:19.117Z",
  "archived_by_actor_id": "archived_by_actor_id",
  "created_at": "2024-10-30T23:58:27.427722Z",
  "created_by_actor_id": "created_by_actor_id",
  "description": "description",
  "name": "ci-deploy-bot",
  "organization_role": "admin",
  "type": "service_account",
  "updated_at": "2024-10-30T23:58:27.427722Z",
  "updated_by_actor_id": "updated_by_actor_id"
}
```

Samir's message can pull `name`, `description` and `organization_role` for the account's values, plus `updated_at` and `updated_by_actor_id` for the edit. The object also carries `id`, `type`, and matching created and archived fields.